# Worked example: validating one Claude-issued assertion

An authorization server whose published `issuer` is `https://auth.example.com` supports Enterprise Managed Auth, the Claude Team and Enterprise feature that replaces OAuth consent with a signed JWT called an identity assertion. A token request arrives at Unix time 1790000010 with `client_id=your-registered-client-id` and `resource=https://mcp.example.com`. The issuer has been matched and its key set fetched. The claims that matter from here on are these:

```json
{
  "sub": "abcdefghijklmnopqrstuvwxyz",
  "aud": ["https://auth.example.com"],
  "client_id": "your-registered-client-id",
  "resource": "https://mcp.example.com",
  "iat": 1790000000,
  "exp": 1790000045,
  "jti": "ABCDEFGHIJKLMNOPQRSTUVWXYZ"
}
```

**Signature and type.** The header's `alg` is ES256 and the signature verifies with a key from the issuer's set. RS256 would also do, while `none`, HS256 or any other algorithm would end the request. The server then confirms that `typ` is `oauth-id-jag+jwt`, by hand if its library doesn't.

**Audience, client, subject.** `aud` is a one-element array holding the published issuer exactly; a plain string would be fine too, but a second element would not. The claim's `client_id` equals the request's, and `sub` exists.

**Time.** `iat` is ten seconds old and `exp` is 35 seconds away, so both pass without using any of the skew allowance, which tops out at 60 seconds.

**Replay.** This issuer hasn't sent this `jti` before. A server allowing the full 60 seconds keeps it until 1790000105 and refuses any repeat. Had `jti` been missing, or the replay store unavailable, the request would be rejected.

**Resource and token.** Claim and parameter both match the published `resource`, so the access token is issued for `https://mcp.example.com` alone. Without the parameter, the token would be for a server that the claim names. A request lacking both parameter and claim also passes this check.